Reviewers at a customer-survey platform spend the day in a dashboard that the company built. A developer wants flagged Claude conversations to appear there with a reply button, and sales asks whether client companies can get the same arrangement.

The platform uses Enterprise Frontier Safeguards, the Messages API feature that gives Zero Data Retention (ZDR) to eligible organizations using Claude's most capable models, with the organization's own team reviewing what automated safety monitoring flags. Its Safety Cases API lets the company's own tools list Safety Cases, read their flagged messages and send the team's response, which covers the dashboard.

For sales, the answer is Enterprise Frontier Safeguards for customer traffic. It lets a company offer the safeguards to its own customers, provided that the company is approved and the customers are eligible.